**Q: Template for an agent's description line in a Claude Code plugin?**

The triggering guide in the agent-development skill of Anthropic's plugin-dev plugin gives this one for the `description:` field in an agent file's YAML frontmatter:

```
description: Use this agent when [conditions]. Typical triggers include [scenario 1 phrased as a prose noun phrase], [scenario 2], and [scenario 3]. See "When to invoke" in the agent body for worked scenarios.
```

It has three parts. The first sentence states the conditions for using the agent, the second lists typical triggers as noun phrases, and the last points to "When to invoke", the part of the agent body that holds worked scenarios. The guide's own filled-in version opens with "Use this agent when you need to review code" and lists triggers such as a pre-PR sanity check.